**Q: Any quick tricks to get a stronger first draft of a brand skill out of Claude Cowork? Reviewing the whole thing cold sounds painful.**

Two practices help. One is to drop an example you like into the working folder, the folder of brand files you gave Claude access to in the Claude desktop app. Claude matches the structure and voice of that example. The other is to add this line to your prompt:

```
flag anything you're not confident about
```

Claude then marks the uncertain parts of the draft, so you know where to look first when you review a skill such as /on-brand.